When scanning access logs for traffic from Anthropic's verdict calls, look for the user agent string `anthropic-dlp/1`. The same requests declare `application/json` as `Content-Type` and `identity` as `Accept-Encoding`. Extra headers may show up next to them if your administrator set up custom request headers. Those three constant values are the fixed headers of Inference hooks, the feature (limited to Claude Enterprise organizations) that posts governed requests to your AI security server.